The response to `GET /v1/organizations/plugins/{plugin_id}/versions/{version}/content`, the archive download of the Claude Enterprise Plugins API, offers no proof that the whole file arrived. Its status can be `200` for an incomplete download, and it does not state the archive's size, so there is no expected length to compare against. After saving the `.zip`, check that it opens before relying on it.